**We want an engineer to OK each action before our deploy-helper agent takes it. It doesn't exist yet. What's the setting called?**

You want the `always_ask` permission policy, under which each tool call waits for approval:

```json
{"type": "always_ask"}
```

With Claude Managed Agents on Amazon Bedrock (beta), a new agent should receive it in the request that creates the agent. It belongs in two places for each toolset that needs approval. One is the toolset's `default_config.permission_policy` (Java, PHP: `defaultConfig.permissionPolicy`; C#, Go: `DefaultConfig.PermissionPolicy`). The other is every per-tool entry in `configs` (C#, Go: `Configs`) that names some other policy, since an entry's policy overrides the toolset's. A waiting call holds the session with no time limit, so your client must respond to the confirmation request or interrupt the session.